**Joining the organization and workspace listings**

*I'm matching Claude's organization rate limit entries to workspace entries. Organization entries have `id`, but workspace entries have no top-level `id`. What's the join key, and will it hold between our staging and production organizations?*

Match the organization entry's `id` to the workspace entry's `rate_limit_id`. The Rate Limits API uses two field names for one identifier. For example, a Claude Opus 5.5 group might show `rlt_01NwFawrTvAijwqn8AjKVBPS` in both places. Whichever listing you read it from, that value is what goes in the `{rate_limit_id}` slot of `POST /v1/organizations/workspaces/{workspace_id}/rate_limits/{rate_limit_id}`.

It won't hold across organizations. Each organization has its own IDs, so fetch them separately for staging and for production instead of copying one set over. The update route isn't available on Claude Platform on AWS.